**`batch.processing_status` and the `mut` batch variable in Rust**

`batch.processing_status` reports where a Message Batch stands in the Claude API, and the batch is finished once it equals `MessageBatchProcessingStatus::Ended`. To see a newer status in the Anthropic Rust SDK, fetch the batch again with `batches.retrieve` and assign the result over the old value. That reassignment is the reason for `let mut batch`.

```rust
let mut batch = batches.create(requests).await?;
while batch.processing_status != MessageBatchProcessingStatus::Ended {
    tokio::time::sleep(std::time::Duration::from_secs(60)).await;
    batch = batches.retrieve(&batch.id).await?;
}
```

The sleep needs `cargo add tokio --features time`.